**Twenty manuals, three hundred manuals, or a team**

Three cases decide how a Q&A agent on Claude Managed Agents (beta) is configured for dynamic workflows. If a question spans hundreds of documents, workflows remain enabled. If a team of helpers or specialists was asked for, they remain enabled too, even when the team takes items singly. If one question merely needs many files read, say twenty manuals, the agent can pass the reading to copies of itself. That setup is a `{"type": "self"}` roster with `workflows: {"type": "disabled"}`, and its `system` prompt omits any workflow-run sentence.